**Drawing mod UI that works in Terminal, Desktop and VS Code**

A Claude Code mod whose `ui.render` hook must show up in the terminal, the Desktop app and the VS Code extension can choose from these render sites (interface extension points): `Spinner`, `AskUserQuestion`, `ToolGroup`, `ToolResult`, `ToolUse`, `AssistantMessage`, `UserMessage`, `AbovePrompt` and `Pane`. Two more work in all three with version conditions. The stack of `AbovePrompt` rows, from Claude Code v2.1.323 on, is `AbovePromptList`. The site that VS Code supports only from extension v2.1.333 on is `CommandOutput`.